Before handing over her spreadsheet, a modelling associate wants to know what will be checked when the team turns it into a written report. The initiating-coverage skill in Anthropic's financial-services repository lists the checks on the Task 2 financial model in its Task 5 (Report Assembly) input verification. The model must exist and be able to be opened. It must hold 5 years of projections and Bull/Base/Bear scenarios. Its revenue-by-product table must be complete at 20-30 rows, and its revenue-by-geography table complete at 15-20 rows. These checks come first because Task 5 extracts its financial tables from the Excel model. A workbook with three forecast years or no Bear case would fail, and the skill would have the task completed before assembly begins.